**Q: I'm new to Managed Agents. When a session goes idle, can my Python code tell that it stopped because of a refusal? I also use MCP tunnels, in case the same release matters there.**

Yes. Version 1.10.0 (2026-09-30) of the Anthropic Python SDK added a refusal stop reason and a `stop_details` field to Managed Agents session idle events. It also added repository error types to Managed Agents session errors.

The release does matter for MCP (Model Context Protocol) tunnels, which it listed as a beta. Tunnel gained a `transport` object that is read-only, and the create response began returning the one-time relay `token`.